The web search server tool on Claude Platform has the type `web_search_20260209` and the name `web_search`. Passing it in `tools` lets Claude search the internet, with Anthropic running the search server-side. The response contains Claude's tool call and a text answer that has the search citations folded in. In the Anthropic Python SDK with `claude-opus-5`:

```python
import anthropic

client = anthropic.Anthropic()

search_response = client.messages.create(
    model="claude-opus-5",
    max_tokens=1024,
    tools=[{"type": "web_search_20260209", "name": "web_search"}],
    messages=[
        {"role": "user", "content": "What is Anthropic's latest model release? Answer in one sentence."}
    ],
)
```